**A teammate ran plain `terraform destroy` in the folder for our Enterprise Frontier Safeguards S3 bucket. It errored out. Did we lose anything?**

Nothing was destroyed. In the Terraform setup for a customer-owned Amazon S3 bucket with Enterprise Frontier Safeguards (EFS, in beta), `terraform destroy` without `-target` fails and removes no resources. The reason is that `prevent_destroy` is set on the key, the bucket, the bucket's settings, and its bucket policy.

If the aim was to remove Anthropic's access, use the removal command in the Terraform file's header instead, with your setup region and values. It is meant to take out only the bucket's roles and their policies, so check that the plan shows just `aws_iam_role` and `aws_iam_role_policy` resources.